Where a self-hosted worker runs matters in the Claude Managed Agents beta (header `managed-agents-2026-04-01`). Inside a `limited` cloud sandbox, the calls that carry its tool results fail once the staged errors that begin on December 14, 2026 arrive: 400 for the session's organization, 400 or 403 for another organization. The cause is the form that those results take. They travel as session events, and sending session events is a restricted call with a key from any organization.